The Honeybadger plugin in the Claude marketplace, Honeybadger's official MCP server, lists eight creation tools: `create_alarm`, `create_check_in`, `create_dashboard`, `create_fault_comment`, `create_ingestion_key`, `create_integration`, `create_project` and `create_site`. Every one of them has a matching delete tool. Those are `delete_alarm`, `delete_check_in`, `delete_dashboard`, `delete_fault_comment`, `delete_ingestion_key`, `delete_integration`, `delete_project` and `delete_site`.